A no-gap change to a Claude Enterprise MCP tunnel on Docker Compose can fail at three checks: when the new proxy starts, when the new tunnel client starts, or when tool calls test the new project. For example, the new tunnel client's log might contain an `at capacity` line. In any of these cases, the second Compose project has to be removed ahead of another attempt. With its name still stored in the `NEW` variable, the removal command is:

```bash
docker compose -p "${NEW:?}" down
```